**Q: We're tight on seats. Will enabling Claude for Academy learners eat into them, or maybe give us extra ones for people who only take courses?**

Neither happens. The "Claude in Academy" setting, which lets your organization's members use Claude Academy's Claude-powered features, leaves your seat count alone: no seats are consumed and none are added. There is a prerequisite, however. A member has to hold a seat in your organization already in order to use those features, which are asking Claude about what they're learning and the lesson tools that make a diagram from a passage or quiz them on it. Turning the setting on therefore doesn't extend the features to someone who has no seat.